**Can I put a system message in the middle of a conversation, or is that Claude API only?**

Mid-conversation system messages, meaning system messages placed partway through a conversation, are generally available on five platforms: the first-party Claude API, Claude Platform on AWS, Amazon Bedrock, Google Cloud Vertex AI and Microsoft Foundry.

The model is the bigger constraint. These support the feature:

- Claude Opus 4.8, Opus 5, Opus 5.5 and Opus 5.6
- Claude Fable 5, Fable 5.1 and Fable 5.2
- Claude Mythos 5, Mythos 5.1 and Mythos 5.2
- Claude Sonnet 5.5 and Sonnet 5.6
- Claude Haiku 5.5

Claude Sonnet 5 does not support it. On Bedrock the API also matters: InvokeModel covers fewer models, and Converse accepts none.